**Q: My client had a rough quarter and I'm dreading the review. Does Anthropic's client-review skill say anything about handling that conversation?**

It does, in its Important Notes: "If performance was bad, address it directly — don't hide or spin". The client-review skill, part of the meeting-prep-agent plugin in the anthropics/financial-services GitHub repository, gives two other pieces of advice on approaching the meeting. One is to know the client beforehand by reviewing notes from the last meeting. The other is to lead with what the client cares about rather than what the advisor wants to talk about.